The Dropbox plugin for Claude organizes a user's Dropbox folders through three operations: creating, copying, and moving content. Its marketplace listing pairs these with async job-status checks, meaning checks on the status of jobs that run asynchronously. Folder organization sits among the plugin's key features, next to search, summaries, shared links, and file requests.